**Q: So I'm going through Zoom recording file types and there's one called TRANSCRIPT and another called VTT. They both sound like the text of the meeting to me. What's the difference?**

They differ in format and purpose. Per the file types reference in the Recording & Transcription guide of the partner-built Zoom plugin for Claude (anthropics/knowledge-work-plugins), the TRANSCRIPT file type is a JSON transcript with timestamps, and its extension is .json. The VTT file type is a captions file in the WebVTT format, and its extension is .vtt. The guide's webhook example for Zoom cloud recordings handles them as separate cases: it saves a `'TRANSCRIPT'` file under the label `'transcript'` and a `'VTT'` file under the label `'captions'`.